An engineer building a team activity board for an online bookstore sees the same colleague listed twice for one date in the Claude Code usage export. He adds a step that keeps the first row per person, and the numbers drop.

Those rows are not duplicates. In the Claude Code Analytics API, a record covers one combination of dimension values, the fields that describe the usage. An actor, meaning a user or API key, gets a separate record for each combination of `terminal_type`, `customer_type`, `subscription_type` and `is_remote` on that day, so using both `vscode` and `tmux` produces separate rows. The daily total is the sum of all the actor's records.

This Python snippet sums `records`, the day's `data` entries collected from every page:

```python
totals = {}
for r in records:
    a = r["actor"]
    key = (a["type"], a.get("email_address") or a.get("api_key_name"))
    totals[key] = totals.get(key, 0) + r["core_metrics"]["lines_of_code"]["added"]
```